Subject lines are short, so a newsletter tool written in Go keeps its output limit tight. After moving to Claude Sonnet 5.6, it occasionally schedules an email with an empty subject, and output usage is higher than the visible words suggest.

Thinking explains both symptoms. On Claude Sonnet 5.6, thinking is billed as output and draws from the same allowance as the answer: `max_tokens`, spelled `MaxTokens` in Go and C#, and `maxTokens` in Java and PHP. If thinking consumes the allowance, the response ends with `stop_reason: "max_tokens"` before any text has been written.

The tool should inspect the stop reason and avoid scheduling an email when the limit was hit. It should also raise `MaxTokens` to leave room for thinking. Thinking can't be disabled on Claude Sonnet 5.6, but `low` effort makes the model think less.